**The `state` field of Compliance Settings**

In the Claude API, `state` is the field of an organization's Compliance Settings that reflects whether the Compliance API is enabled. It is an object whose `type` is `enabled` or `disabled`. A response from `POST /v1/organizations/compliance_settings` such as the one below shows an organization whose Compliance API is on:

```json
{
  "state": {
    "type": "enabled"
  },
  "type": "compliance_settings"
}
```